**Operator-only auth is off. Customer token expired, so I fell back to the service account and got a 403. What's the right fallback order?**

The service account isn't a fallback in that configuration. With operator-only authentication turned off in Claude Platform OAuth linked billing (beta), only the customer's own access token can bill them. A Claude API request from your service account alone gets 403 `user_profile_not_billable`, even while the customer shows as **Linked**.

Work through it this way:

1. If you hold a current access token for the customer, send the request with it.
2. If that token has expired, refresh the OAuth tokens first and use the new access token.
3. If you hold no refresh token, or the refresh returns `invalid_grant`, link the customer again.